# How to roll out Claude Tag in your organization

Claude Tag brings Claude into Slack so that people can tag @Claude and hand it tasks. It is in beta for Team and Enterprise plans. The person doing the rollout must be a Primary Owner or Owner, because the Admin role can't set up Claude Tag's access and channels.

1. **Start from an installed app.** Setup begins after the Claude app is installed.
2. **Do the core setup.** Provision Claude's identity, connect your organization's tools and repositories, and choose the channels Claude Tag can work in.
3. **Place credentials and repositories at the right level.** Organization-wide access applies everywhere Claude Tag is installed. Workspace access covers every public channel in one Slack workspace. Private channel access adds extras on top of what the workspace grants. Each level inherits the permissions and memory of the one above it.
4. **Decide who may use it.** In **Organization settings > Claude Tag**, Member Access has three modes: anyone in the Slack workspace, any member of your Claude organization, or only members whose role allows it. That last mode is role-based access and is available on the Claude Enterprise plan. Your choice governs channel mentions and direct messages alike.
5. **Set spend limits.** The organization-wide limit is a hard cap on total Claude Tag spend across every channel, and spend can't exceed it. Individual channels can have their own limits on top of that cap, and new channels inherit a default limit. Admins are notified at 75% and 95% of any limit.

Once a channel is ready, the people on your team have nothing to set up individually.